Billing questions about a PlanetScale account map to two tools that Claude can use: `planetscale_list_invoices` lists invoices, and `planetscale_get_invoice_line_items` retrieves line items for an invoice. For regions and cluster sizes there are two more, `planetscale_list_regions_for_organization` for an organization's regions and `planetscale_list_cluster_size_skus` for cluster size SKUs. The four are provided by the PlanetScale connector, which users can add to Claude from its Claude marketplace listing.